A backend engineer at a tutoring company resends blocked Claude Fable 5 conversations to Claude Opus 4.8 from his own service. Before each retry he adds a line to the system prompt, and each retry is billed as a fresh cache write.

To avoid the switching cost he should redeem the fallback credit token, which a Fable 5 request blocked by safety classifiers returns in `stop_details` when it had a billable cached prefix. The follow-up Opus 4.8 request needs three things:

1. The header `anthropic-beta: fallback-credit-2026-06-01`.
2. The token as the top-level `fallback_credit_token` parameter.
3. Exactly the same `system`, `messages` and `tools` as the blocked request, so the added line has to go.

The prefix cached on the Fable request is then billed at the cache-read rate, and the retry costs what it would have if the conversation had been on Opus all along. This flow is for client-side fallback only.